The Salesforce connector for Claude Tag gives Claude access to an organization's CRM records. Once it is connected, Claude can read four kinds of Salesforce records: accounts, contacts, opportunities and cases. That access works in any channel where the connector is on. Writing is conditional: Claude can update CRM records only when write access has been granted to it, and without that grant the connection is for reading.